**Our Claude Tag pipeline ran clean for weeks, nobody touched the Terraform code, and now the workspace apply fails every run. An owner changed the runner pool in the meantime. Will it sort itself out?**

It won't. Once an organization owner moves a Claude Tag channel or workspace onto a restricted runner pool, each Terraform apply fails until the resource's `environment_id` names that pool. Your unchanged configuration would change or clear the stored pool ID, which the API refuses with `runner_pool_restricted`, so retrying gives the same result.

Look up the pool's `ccpool_` ID in `settings.environment_id` on the workspace data source (or the channel data source for a channel), add it to the resource's `settings` as `environment_id`, and apply. The Claude Tag API is in beta and limited to Claude Enterprise organizations.